**Explaining a refused or questioned model switch to the user**

When a Claude Code hook denies a model change, the user is shown why, and a client that sent `set_model` receives the same explanation as its error. When the hook asks for confirmation instead, the explanation is displayed inside the prompt. An approved change discards it, so text attached to `"allow"` is never used. In each case the wording comes from `permissionDecisionReason`, a field of the `hookSpecificOutput` object returned by a PreModelSwitch hook, the event that precedes requested switches from v2.1.251 on.

```json
{
  "hookSpecificOutput": {
    "hookEventName": "PreModelSwitch",
    "permissionDecision": "deny",
    "permissionDecisionReason": "Use a newer model."
  }
}
```